A developer maintaining a real-estate listing writer wants to tell Claude when its streamed tool arguments were unreadable. In her Python error handler she tries to build an error reply for the tool call, then finds she has no call identifier to put in it.

An error `tool_result` on the Claude API answers a specific `tool_use` block through its `tool_use_id`. With `eager_input_streaming`, which sends tool input unbuffered, the SDK may raise a parse error before that block completes. This happens with the Python stream and with either tool runner (beta), Python or TypeScript. In that case there is no `tool_use_id` to answer, so the request has to be re-issued, with a cap on retries.

The error-result route suits a different situation, where the client still holds the block: a manual loop after `get_final_message()` or `finalMessage()`, or a raw SSE client. There it returns the bad text with `is_error: true`.